Labeling every result in a Claude usage export means handling two blanks. Activity in an organization's default workspace comes with no workspace identifier, so `workspace_id` reads `null` for its usage and its costs. Requests made from the Claude Console playground, or earlier from the legacy Anthropic Workbench, belong to no API key, which leaves `api_key_id` as `null`; grouping on that dimension doesn't fill it in. Both conventions come from the legacy Usage and Cost API, supported for Claude Console organizations.